**Cloud provider secrets at uninstall of the Claude Code GitHub Action**

`AWS_ROLE_TO_ASSUME`, the `GCP_*` secrets, and the `AZURE_*` secrets are examples of provider secrets to delete when uninstalling a Claude Code GitHub Action that was configured with a cloud provider. Such an installation also calls for uninstalling the custom GitHub App and removing its `APP_ID` and `APP_PRIVATE_KEY` secrets. These steps come in addition to the ordinary removal steps, such as deleting the workflow files.